**Q: We escalate hard tickets from Claude Sonnet 5.6 to Claude Opus 5.6, then hand them back. I assume reasoning is portable both ways within a generation?**

It isn't. Reasoning, stored in thinking blocks, carries over from Claude Sonnet 5.6 only to Claude Opus 5.6, so your escalation step keeps it.

The return trip differs. Reasoning carries over to Claude Sonnet 5.6 only from these models:

* Claude Sonnet 5.5 or earlier
* Claude Opus 5.5 or earlier
* Claude Haiku 5.5 or earlier

Claude Opus 5.6 isn't on that list, so its reasoning doesn't come back with the ticket. When the conversation returns, Claude Sonnet 5.6 does read its own earlier blocks again. Keep sending the full history to the Messages API at every switch.